**Q: I changed a plugin and my host app still displays the old command list. Does the TypeScript Agent SDK have a call that reloads plugins and tells me what's available afterwards?**

Yes, `reloadPlugins()`. Version 0.2.85 of the Claude Agent SDK for TypeScript added this SDK method. Calling it reloads plugins, and you receive three refreshed sets of information in return: the commands, the agents, and the status of MCP (Model Context Protocol) servers. For your stale list, call `reloadPlugins()` after the plugin changes and redraw the interface from the refreshed commands. The refreshed agents and MCP server status let you update those displays from the same call. Releases before 0.2.85 don't have the method.